# Troubleshooting: a cloud scheduled task says the skill was not found

**Symptom.** A skill runs normally in your Claude Code terminal sessions. When a cloud scheduled task invokes the same skill, Claude Code reports that the skill was not found.

**Cause.** The skill is a personal skill, meaning that its `SKILL.md` exists only under `~/.claude/skills/` on your own machine. Every run of a cloud scheduled task begins as a fresh cloud session, and cloud sessions don't read that folder. Cowork sessions don't read it either.

**Confirm the task type.** Desktop scheduled tasks behave differently. They execute locally on your machine and do load `~/.claude/skills/`, so this explanation applies to cloud tasks only.

**Fix 1: enable the skill for your claude.ai account.** This route has the widest reach. It makes the skill available in Cowork sessions, in cloud sessions and in a project's cloud threads. One exception applies: some sessions in a self-hosted environment don't load the skills from your account.

**Fix 2: commit the skill to the repository.** For cloud sessions, you can place the skill in the repository instead. For a skill named `triage`, the committed file is:

```text
.claude/skills/triage/SKILL.md
```

If the work happens in a project, check which of its cloud threads load the repository's skills before depending on this route.

**A fix that doesn't work.** Packaging the skill in a plugin and enabling that plugin only in your user settings leaves the error in place, because plugins enabled only there don't load in cloud sessions.